**Glossary for the Claude Enterprise MCP tunnel Helm chart**

**`values.yaml`.** The engineer writes this file before deploying. It identifies the tunnel with `tunnel.id` and `tunnel.domain`, lists the routes, and can carry forward proxy values. No token is written into it.

**`tunnel.connectTokenSecret`.** This key holds the name of the Kubernetes Secret that stores the connect token, `tunnel-connect`.

**`certificates.setupTokenSecret`.** This key names `tunnel-setup`, the Secret for the Owner's setup token. The setup component uses that token to add a certificate authority through the tunnel certificate API, which is in beta.

**Route.** A route is an entry under `gateway.config.routes`, such as `docs: http://docs-mcp.example.corp:8080`, and a stack needs at least one. The name allows lowercase letters, digits, and hyphens. The URL has a scheme, host, and port, but never a path, and `https://` adds a requirement for `include_system_cas` or a mounted `ca_file` in the proxy settings.

**Routed server.** Only an MCP server that requires OAuth qualifies, along with its authorization server when sign-in needs it. An authorization server gets a route if it's inside your network or if its source-IP allowlist blocks Anthropic.

**`gateway.image` and `tunnel.client.image`.** These keys point the deployment at images that you built for a forward proxy: the first for `tunnel-gateway` (the proxy), the second for `tunnel-client`. Each takes a `repository` and a `digest`, and both go under the `gateway` and `tunnel` keys that the file already has. After rendering the chart, confirm that the images show your digests.

**`imagePullSecrets`.** A pull Secret for those images is listed here, and it has to be created before you deploy.